**Where the AWS region goes when updating a Managed Agents deployment**

To reach a particular AWS region when changing a Managed Agents deployment through Claude Platform on AWS, put the region into the hostname. The host begins with `aws-external-anthropic`, continues with the region, and ends with `api.aws`. After it come `/v1/deployments/` and the ID of the deployment, which is the agent configuration being edited:

```bash
curl https://aws-external-anthropic.$AWS_REGION.api.aws/v1/deployments/$DEPLOYMENT_ID
```

That line shows the address only, and a real call adds headers, SigV4 signing and a JSON body. The address belongs to Update Deployment, the beta `POST /v1/deployments/{deployment_id}` operation.